`BetaManagedAgentsWebFetchToolConfigParams` and `BetaManagedAgentsWebSearchToolConfigParams` configure the `web_fetch` and `web_search` tools of a Claude Managed Agents (beta) agent in the Java SDK. Building each one with `.enabled(false)` switches that tool off. Each config is attached with its own `.addConfig(...)` call on the `BetaManagedAgentsAgentToolset20260401Params` builder, and both classes are imported from `com.anthropic.models.beta.agents`.

```java
BetaManagedAgentsAgentToolset20260401Params.builder()
    .addConfig(BetaManagedAgentsWebFetchToolConfigParams.builder().enabled(false).build())
    .addConfig(BetaManagedAgentsWebSearchToolConfigParams.builder().enabled(false).build())
    .build()
```